**The reason skill scanning alters text in Claude Desktop on 3P**

Skill scanning in Claude Desktop on third-party (3P) uses a model to review the text of user-added skills and plugins. That model doesn't see some characters, whereas a program that runs the file acts on every character. To deal with this difference, Claude Desktop removes or replaces those characters first, sends the resulting text to the model, and then saves that same text. The saved version of the file is therefore the version that the scanning model received.